Inference hooks are a Claude feature that left beta on October 20, 2026. The status change was announced for one kind of organization, Claude Enterprise organizations. A Claude Enterprise team that still lists inference hooks among its beta features can update that record, because the beta label has not applied to them since that date.